# Choosing between cost, speed and thoroughness on Claude Platform

Several Claude Platform features change what a request costs or how quickly it finishes. They act on different things, so start from the constraint you have.

**Many requests, and nobody waiting for the answers.** Use batch processing. It takes many Messages API requests as one batch, processes them asynchronously, and charges half the standard price. Classifying a backlog of support tickets fits this pattern.

**A person watching the output arrive.** Consider fast mode, which yields up to 2.5 times more output tokens per second. It works on supported models only, and it carries premium pricing. Where batch processing gives up immediacy for a lower price, fast mode pays more for speed.

**Responses that use more tokens than the task deserves.** Adjust effort, the setting that governs how many tokens Claude spends on a response. It trades thoroughness for token efficiency. If a conversation's needs change partway through, per-message effort sets a different level for later turns through a per-message `output_config`, and the prompt cache (the stored prompt prefix that requests reuse) is kept.

**A fast model that sometimes needs stronger guidance.** The advisor tool pairs two models. The faster one, called the executor, does the generating, and it can consult a more capable advisor model in the middle of generation for a plan or a course correction.

Because support can depend on the model, check the one you intend to use. The Models API lets code do this: for every available model it returns `max_input_tokens`, `max_tokens` and a `capabilities` object, from which a program can discover which capabilities that model supports.